Priya maintains a Claude Code plugin for her team's mobile app and wants to add an autonomous helper to it. She knows what the helper should do, but she has never written the configuration file and would rather have Claude draft it.

Anthropic's GitHub repository anthropics/claude-plugins-official has a template for this. It belongs to plugin-dev, a toolkit for developing Claude Code plugins, and sits in the examples folder of its agent-development skill:

```
plugins/plugin-dev/skills/agent-development/examples/agent-creation-prompt.md
```

The file is titled "AI-Assisted Agent Generation Template". It is meant for generating agents by using Claude with the agent creation system prompt. Priya loads that system prompt, describes the agent she needs, and asks Claude for a JSON configuration. She then turns the JSON into a Markdown agent file in her plugin's `agents/` folder. The template also includes worked examples, starting with a code review agent.